**Q: My `Completed` group is huge. Can I clear it in one go, and will I lose those conversations?**

Move the selection to the group header in Claude Code's agent view and press `Ctrl+X`. After you confirm, every session in that group is deleted, apart from any that Claude Code refuses to delete.

The conversations aren't lost. A deleted session's transcript stays on your local machine, and you can get to it with:

```bash
claude --resume
```

`Completed` holds failed and stopped sessions as well as finished ones, so look through the group before you confirm. Agent view is in research preview and its shortcuts may change.